A customer service lead at an injection molder has never told a customer that faulty housings were shipped, and he doesn't know what such a notice should cover.

Anthropic's Claude for Manufacturing plugin sets out the contents in its `ncr-writeup` skill. An escape is a nonconforming part that reached a customer, and the escape notification draft contains five things:

- The part, revision, quantity shipped and the shipments involved.
- What the nonconformance is, in plain terms, against the cited requirement.
- What the customer is asked to do, usually to quarantine the receipt and confirm whether any have been installed or shipped on.
- What the plant is doing about it and when the customer will hear next.
- The reference of the nonconformance report (NCR).

The skill has Claude produce this automatically once containment finds parts at a customer. It remains a draft until a quality owner approves it.